**Microsoft 365 connector troubleshooting: a missing document**

When Claude's Microsoft 365 connector can't find a document you know exists, work through these checks:

1. Verify that you can access the document directly in Microsoft 365.
2. Make sure it's in SharePoint or OneDrive and not stored locally on your machine.
3. Allow time, since recently uploaded files may not be searchable yet.
4. With a work or school account, name the SharePoint site or library in your prompt.
5. Search by exact file name or by unique keywords from the document.

On Enterprise plans, a blocked sensitivity label can also keep a document out of results.